A new supplier portal has gone live at a bicycle manufacturer, and a script tries to add its domain entry to a Bundle through the Claude Tag API, a beta limited to Claude Enterprise organizations. The manufacturer uses customer-managed encryption keys (CMEK), and the call fails with `400` and `cmek_operation_unsupported`.

An organization on CMEK gets that code when it adds a repository or plugin, or when it adds or updates a credential or domain entry. The message takes one of two forms, with braces marking the part that varies:

```text
{field}: entries cannot be added through this API for an organization that uses customer-managed encryption keys
```

```text
this API stores no {credential or domain} for an organization that uses customer-managed encryption keys
```

The cause lies in the organization's setup, so the developer asks the Anthropic account team what the organization can change.